Load tests for an airline's rebooking assistant run against the Claude API from a development environment. The engineer sprinkled sleep calls through the test harness to keep its per-minute volume down, but teammates keep deleting them.

A workspace rate limit puts the restriction on the platform side. Workspaces separate environments within an organization, and a workspace's rate limits can restrict requests per minute, input tokens per minute, or output tokens per minute. With the tests running in a development workspace, the engineer does the following in the Claude Console:

1. Opens Rate limits at `platform.claude.com/spending/rate-limits`.
2. Picks the development workspace from the **Workspace** dropdown menu.
3. Clicks **Edit** next to the model that the tests call.

Such a limit can keep the workspace under the organization's rate limits. It can't raise them.